**A conversation on a developer's first day with Inference hooks**

The junior engineer had been assigned to enforce a model allowlist in the company's Claude Enterprise organization.

"Which Anthropic endpoint do I call to block a prompt?" she asked.

"For Inference hooks, Anthropic does the calling," the senior engineer said. "The feature needs an AI security server, which is an HTTPS service run by us or by our security vendor. Anthropic sends it the conversation transcript and waits for allow or deny. You may be thinking of the Compliance API, where our own code sends requests to Anthropic's API."

"So I'm writing a server. What do I have to learn?"

"Four subjects. The first is the schemas for the request and the verdict. The second is signature verification, so that you can confirm a request came from Anthropic; signing follows the Standard Webhooks specification once we generate our signing secret. After those come the operational semantics and the integration patterns."

"And when it's deployed, does blocking start?"

"There's configuration to do as well, and it requires the `organization:manage` permission in claude.ai. Only the Owner and Primary owner roles have it. One of them allows Inference hooks for the organization, sets up and tests your server, picks what gets checked, picks how failures are handled, and enforces the verdicts."

She asked how quickly the server had to respond.

"Within the verdict timeout that our organization configures, which defaults to 5 seconds. When you deny a request, put your reason in the verdict's `deny_reason` field. The user sees that text first, followed by a standing message from the administrators. In voice mode the reason isn't shown, and the call usually ends with a general error message."